**Create a Memory Store with curl on the Claude API**

Create a Memory Store is the beta Claude API endpoint that makes a named container for agent memories. With curl, the request goes to `https://api.anthropic.com/v1/memory_stores` with a JSON body, an `anthropic-version` header, the required beta value in `anthropic-beta`, and the API key as a bearer token in `Authorization`. This example creates a store named `x`:

```bash
curl https://api.anthropic.com/v1/memory_stores \
    -H 'Content-Type: application/json' \
    -H 'anthropic-version: 2026-10-21' \
    -H 'anthropic-beta: agent-memory-2026-07-22' \
    -H "Authorization: Bearer $ANTHROPIC_API_KEY" \
    -d '{"name": "x"}'
```